**What the toolset leaves for the screenshots and the version to decide**

The `computer_toolset_20260801` entry, which turns on Claude's computer use tool, has no field for screen dimensions and none for a display number. It needs neither, because every coordinate Claude sends is expressed in the pixel space of the screenshots your application returns. A `name` field is absent for a different reason: the names of the member tools (the individual actions, such as `left_click` or `zoom`) are fixed by the toolset version. Sending `display_width_px`, `display_height_px`, `display_number` or `name` produces an `invalid_request_error`.